**We're on Enterprise and want to cut off the Claude mobile apps for one department only. How?**

Use a custom role, which is an Enterprise-only way to apply the Mobile app restriction:

1. In Organization settings > Roles, create a custom role or open one.
2. Choose an option on the Restrictions tab.
3. Click "Save."
4. Assign the role to a group and add the department's members to it.
5. On the Members page, switch each person's role to Custom, which limits them to what their custom roles grant.

Before step 3, review the role's access. A new role begins with every capability, connector, and model your organization allows, and access adds up across custom roles, so turn off anything these people shouldn't have.